`--all` widens `ant auth logout` in the Anthropic CLI: without it, only the active profile's tokens are deleted, and with it, every profile is deleted. Clear `ANTHROPIC_BASE_URL` first, because from `ant` 2.9.0 logout also revokes tokens and can send them to a proxy or gateway named in that variable. Where `env` exists, use `env -u ANTHROPIC_BASE_URL ant auth logout`. PowerShell has no `env`, so open a new window (the command clears the variable for that window) and run:

```powershell
$env:ANTHROPIC_BASE_URL = $null; ant auth logout
```